After a month of generating thousands of product descriptions, a furniture retailer checks the storage it supplied to its Claude-based copywriting vendor. It finds readable records for only a handful of requests and files a bug saying that most conversations are missing.

Nothing is necessarily broken. The readable records are Transcripts, part of Enterprise Frontier Safeguards (EFS) on Claude Platform. A Transcript is a readable copy of prompts and responses, and the team of a customer who holds the bucket can read it. The customer's bucket receives Transcripts only for requests that lead to a Safety Case, which the retailer's team reviews. Requests without a Safety Case produce no Transcript there, so the bucket isn't a complete readable log. The vendor's prompts and instructions from the retailer's traffic are stored in the bucket in encrypted form as Sealed Safety Data, which the retailer's team can't read.